A developer at a travel company built a trip-planning coordinator that hands hotel research to a second agent. Her dashboard shows the coordinator's words as they are written, then goes blank for two minutes while the research runs, and she suspects a hang.

Nothing is broken. In a multiagent session of Claude Managed Agents (beta, header `managed-agents-2026-04-01`), the session-level stream previews only the primary thread's text as it is generated. A subagent, meaning an agent that the coordinator delegates to, shows its output only after its whole turn has been buffered. A two-minute research turn therefore means two minutes with nothing to see from it.

To watch the research as it happens, she can stream the subagent's own session thread and pass `event_deltas` there. Thread streams accept the same parameter as the session-level stream; in the Python SDK this needs `anthropic>=0.118.0`.